Nadia owns a design agency's long-standing Claude Team organization. A colleague mentions an outside service that is now available to link to Claude, and neither Nadia nor the Primary Owner remembers adding it. There is a likely explanation: in November 2026, Anthropic added connectors to some existing Team organizations. Connectors are the links that let Claude access a service, retrieve data and take actions in it. The change reached some Team organizations, not all of them.

To see exactly which connectors her organization has, Nadia goes to Organization settings > Connectors, where she can also remove any that she doesn't want. An enabled connector is available to the team, but enabling alone doesn't grant access, because each person still authenticates individually before using it.